**Two services, same API, different response shapes**

One service calls the Files and Skills endpoints over raw HTTP with `files-api-2025-04-14` and `skills-2025-10-02` set, and it gets beta shapes. A second service uses Claude's Go SDK 1.68.0 and gets the non-beta shapes, even through the beta namespace. The reason is an August 27, 2026 change: `client.beta.files` and `client.beta.skills` quit sending those headers and started matching `client.files` and `client.skills`. Python SDK 1.2.0, TypeScript SDK 0.122.0, Java SDK 2.59.0, Ruby SDK 1.67.0, and C# SDK 12.44.0 made the same change.